On a travel-itinerary site, the live progress panel occasionally starts in the middle: the first steps of the agent's work never appear. The Rust code posts the traveler's request and only afterwards begins listening. A Claude Managed Agents (beta) event stream carries only the events that happen after it opens, so anything emitted in that gap is not delivered on it.

Swapping the order fixes this. With the Rust SDK, open the stream, send the message, then pull events with `try_next()`:

```rust
use anthropic::types::beta::sessions::events::{
    BetaManagedAgentsEventParams as UserEvent,
    BetaManagedAgentsStreamSessionEvents as Event, EventSendParams,
};

let events = client.beta().sessions().events();
let mut stream = events.stream(&session.id).await?;
let event = UserEvent::user_message("Plan three days in Lisbon");
events.send(EventSendParams::builder().session_id(&session.id).events([event]).build()).await?;

while let Some(event) = stream.try_next().await? {
    match event {
        Event::SessionStatusTerminated(_) => break,
        // arms for messages, tool calls and idle status
        _ => {}
    }
}
```

The `_ => {}` arm absorbs event types that the panel does not handle.